**Drafting a runbook for Azure Key Vault encryption on Claude Platform. What's the order of operations in the Console, and where's the point of no return?**

For a customer-managed encryption key (CMEK), the Claude Console sequence has five stages:

1. Open **Encryption keys** on the Data retention page.
2. Click **Add key**, enter a **Display name**, select **Azure Key Vault**, and click **Continue**.
3. Enter the **Vault URI**, **Key name** and **Tenant ID**, leave **Client ID** empty, and click **Add**.
4. Click **Verify** next to the key and look for **Connected**.
5. Attach the key to a workspace.

Stage 5 is the irreversible one. An attached key can't be removed from the workspace or replaced. If your runbook favors scripts, the Admin API can handle the add-and-attach part instead.